Overnight, with nobody there to answer a question, a run of Claude for Manufacturing has to keep going without making the user's decisions for them. Asking is impossible, blocking is ruled out, and so is deciding on the user's behalf. According to the plugin's `approval-gates.md` file, a silent change is never applied and a provisional figure is never passed off as a settled one. The plugin calls this unattended run Chain 3.